A developer at an architecture studio wants an agent to follow the firm's house procedure for drafting project summaries. He has been pasting the same instructions into every message. The hosted Managed Agents examples for skills look like a better fit, but his agent runs on a self-hosted Claude Managed Agents server.

Skills do work on a self-hosted server, with two points to observe. The prebuilt skills used in the hosted Skills examples aren't available there, so those examples can't run unchanged. He uploads a custom skill of his own instead.

Layout is the other point. Each skill's files stay in one top-level folder:

```text
my-skill/SKILL.md
```

He writes the firm's procedure as a custom skill, keeps `SKILL.md` and any other files of that skill inside the single folder, and uploads it.